A chief of staff at a logistics company has been asked to suggest a few pilot projects for an AI assistant in the company chat, and she would rather adapt proven workflows than invent them.

One place to start is Anthropic's article "How Anthropic employees use Claude Tag," written by Aleksandra Todorova and dated August 28, 2026. Claude Tag is the product that lets people tag @Claude in tools like Slack. The article highlighted three internal workflows, with the prompts employees used: producing customer-ready collateral, compiling weekly issue reports, and running legal review. It invited readers to borrow or adapt whichever fit their work. It also said Anthropic had assembled more than a dozen Claude Tag use case examples inspired by its own work, along with specific prompts and setup instructions.